A founder planning an AI feature for her small software company has to tell investors how long a first working version might take and how often updates could follow. She looks for a real example from a company of similar size. Quillit, a qualitative market research product developed by Civicom and built on the Claude Platform, is one such case, and Anthropic's case study lists the company size as small. According to that case study, Quillit implemented its MVP, the minimum viable product or first usable version, in 3 months. New features were then added every 1-2 months. These timings describe Quillit's own project with Claude.